# Lecture notes: what Claude may use, and what it may leave unanswered

**1. The problem.** Even the most advanced language models, Claude among them, sometimes hallucinate. The term covers two failures: text that is factually wrong, and text that conflicts with the context supplied in the request. Either one weakens trust in an application built on the Claude API.

**2. Permission to stop.** A basic countermeasure is to tell Claude outright that "I don't know" is an acceptable reply. Granting that permission in the prompt can reduce false information drastically.

**3. Two triggers, one sentence.** An uncertainty instruction can name two separate situations: Claude is unsure about something, or the material doesn't contain what is needed. Anthropic's example prompt for analyzing a merger and acquisition (M&A) report covers both:

```text
If you're unsure about any aspect or if the report lacks necessary information, say "I don't have enough information to confidently assess this."
```

**4. Limiting the inputs.** External knowledge restriction is an advanced technique for answers that must come strictly from supplied material. The prompt states explicitly that Claude should use the provided documents alone and set its general knowledge aside.

**5. Combining 3 and 4.** The restriction says where answers may come from, and the uncertainty line says what to write when that place is empty. A prompt for questions about a board game rulebook could read:

```text
Answer from the rulebook below only, not from general knowledge.
If the rulebook is silent or you are unsure, say "I don't know."
```

**6. Limits.** These methods shrink the problem significantly, yet some hallucinations remain possible. Critical information always needs validation, above all when a decision is high-stakes.